A business that wants to turn its website into a customer support AI Agent, and to test that agent on a real customer question, can do both through a plugin in the Claude marketplace. The plugin is called Quickchat AI. Its listing describes the website as the starting point for building the agent and a real customer question as the way to try it out.